Field technicians at an elevator maintenance firm talk to Claude hands-free in voice mode through Claude Enterprise. The developer writing their outage guide asks what they'll notice if the cloud service holding the firm's encryption key goes down.

Possibly nothing at first. With customer-managed encryption keys (CMEK), the key lives in your key management service (KMS), and a KMS outage can stop Anthropic from reaching it. Requests that store data under the key might still succeed for up to 1 hour. After that, they fail until Anthropic can reach the key again. On Claude Enterprise, these requests include messages in chat and in voice mode.

The guide should say that working messages early in an outage don't prove the key is reachable, and that typing in chat isn't a fallback for voice mode, since both are affected.